**Q: I thought any backgrounded Bash command keeps running past the turn. Why did the one my subagent started stop when the subagent finished?**

Who owns the command matters. When a subagent running in the foreground owns a backgrounded command, that command ends when the subagent's run ends. Commands started by the main conversation or by background subagents survive the turn.

The TypeScript Agent SDK shows the difference on `BashOutput`, the `Bash` tool's result type. Claude Code sets `backgroundEndsWithFinalResponse` to `true` on commands that end with the foreground subagent's run, and omits the field when the command survives the turn. The field is typed `backgroundEndsWithFinalResponse?: true`, so it is either `true` or absent. It requires Claude Code v2.1.227 or later.